`cloudflare-worker/`, `modal/`, `daytona/`, `vercel/` and `docker-memory/` are self-hosted sandbox demos in the anthropics/claude-quickstarts repository that handle the environment key differently from `cloudflare-containers/`. The environment key can claim any session's work in the environment, and `cloudflare-containers/` passes it into every container, where the agent can read it. By contrast, `cloudflare-worker/` keeps the key out of anything the agent can read. The other four give each sandbox a per-session token instead of the environment key.